**The "CALLBACK FIRED!" test**

The "CALLBACK FIRED!" test is a quick check from the Windows message loop guide in the Zoom plugin for Claude. It adds one log line to the authentication callback of a Zoom Windows SDK app:

```cpp
void onAuthenticationReturn(AuthResult ret) {
    std::cout << "CALLBACK FIRED!" << std::endl;  // Does this ever print?
}
```

According to the guide, an app that never prints the line is not processing Windows messages, which the SDK depends on to deliver its callbacks.